**Our sensor export starts a bit after the defect happened. Can the inspection-to-capa skill in Claude for Manufacturing use the nearby readings as a stand-in?**

The skill says not to. If the sensor export is unavailable, or if it exists but misses the event window, the `inspection-to-capa` skill in Anthropic's Claude for Manufacturing plugin instructs Claude to say so and not to reason from adjacent data as if it were the event. In your case the output should state that the export does not cover the moment in question. Readings from just after the defect are not to be presented as a record of the defect itself. The skill also has Claude state each source's coverage window in the evidence appendix, which is where the gap becomes visible.